Before choosing a model for a gardening-advice chatbot, its developer lists the setup work that each candidate needs on Claude Models on Google Cloud (Google managed), the offering that Google runs in Agent Platform. Claude Opus 5.6 turns out to have an extra entry.

Data handling on this offering is governed by Google Cloud. Claude Opus 5.6 belongs to a group called Covered Models, which require 30-day data retention unless you qualify to use them with zero data retention. Your account team can say whether you qualify. For Claude Opus 5.6, the requirement is met by turning on data sharing, a setting that gives Anthropic access to your prompts to that model and its responses. For any other Covered Model, open that model's page from Google Cloud's "Anthropic's Claude on Google Cloud models" documentation and follow the steps there to enable it.